**Since the MCP tunnel is a Claude Enterprise feature, I figured Anthropic answers for whatever flows through it. Is that so? And who do we tell if something looks wrong?**

Responsibility for the traffic sits with you. An organization that runs a Claude Enterprise MCP tunnel is responsible for all content and traffic that transits the tunnel. Anthropic's tasks are restricting tunnel access, validating your server certificate against your certificate authority (CA), and sending Claude's requests only to tunnels you own. If you suspect a compromise, your organization must notify its Anthropic account team. Suspicion is the trigger, so you don't need confirmation first. One example is a CA on the tunnel's page that stays unexplained after you rule out an old CA that an install still serves.